**Anthropic TypeScript SDK: which calls create, fetch, edit and list my organization's workspaces?**

All four are beta methods on `client.beta.organization.workspaces`, where `client` is your Anthropic SDK client.

```ts
// POST /v1/organizations/workspaces
client.beta.organization.workspaces.create({ ...params });

// GET /v1/organizations/workspaces/{workspace_id}
client.beta.organization.workspaces.retrieve(workspaceID, { ...params });

// POST /v1/organizations/workspaces/{workspace_id}
client.beta.organization.workspaces.update(workspaceID, { ...params });

// GET /v1/organizations/workspaces
client.beta.organization.workspaces.list({ ...params });
```

The methods that deal with a single workspace (`create`, `retrieve` and `update`) each return a `BetaWorkspace`, while `list` returns a `BetaWorkspacesPage`. You pass a workspace ID as the first argument to `retrieve` and `update`. The `create` and `list` methods work on the collection path and take only a params object.